The prompt cache's lookback window, the 20 positions that a `cache_control` breakpoint searches backward for a prior entry, does not count every block separately on the Claude API. A run of consecutive `tool_use` blocks (the model's tool calls) occupies one position. A run of consecutive `tool_result` blocks (the outputs returned for those calls) also occupies one. A turn containing many parallel tool calls therefore leaves the previous request's cache entry inside the window.